# Troubleshooting: one MCP server or connector fails behind the proxy

**Symptom.** In Claude Desktop on 3P, chat works through the corporate proxy, but one MCP server or built-in connector cannot reach its service.

**Cause.** Each kind of server gets its proxy in its own way. The *app proxy* is the proxy from `egressProxyUrl` or `egressProxyPacUrl` when either managed key is set, and the OS proxy otherwise. Identify the kind of server first.

- **Remote managed MCP server.** The app opens this connection, so the app proxy applies.
- **Remote server bundled by a marketplace or user-added plugin, in the Claude tab.** The agent (the Claude Code engine) connects, using the one proxy resolved for the inference endpoint. Its own remote MCP connections in Code sessions do the same.
- **Local (`stdio`) server in `managedMcpServers`.** The app passes it no proxy variables. Put `HTTPS_PROXY` in the entry's `env`, or make its `envHelper` script print the variable. The admin console field for this is **Environment helper script**.
- **Built-in GitHub connector.** The app proxy is resolved when the app starts the connector's server, for instance at launch or after a sign-in. The lookup is for the GitHub API host: `api.github.com`, `api.<tenant>.ghe.com` for a `ghe.com` tenant, or your GitHub Enterprise Server instance's host. An answer containing only SOCKS proxies makes the server connect directly.
- **Local Microsoft 365 connector.** The app proxy is resolved for the Microsoft Graph host at connector start. In Claude Desktop 20.24353.0 or later, a connector that starts without a proxy while `egressProxyPacUrl` is set follows the PAC (proxy auto-configuration) script host by host.